**My module already declares `anthropic_beta_agent` and `anthropic_beta_memory_store`. Moving it to Claude Managed Agents on Amazon Bedrock is only a credentials change, right?**

It takes more than that, because the Anthropic Terraform provider has separate resource types for that platform. On Claude Managed Agents on Amazon Bedrock, you can use these three resources and their data sources:

- `anthropic_beta_bedrock_agent`
- `anthropic_beta_bedrock_memory_store`
- `anthropic_beta_bedrock_memory`

All three are `beta_` types, so they call a beta API. Declare your agents, memory stores and memories with these names rather than the ones in your module.

The provider block changes meaning too. On this platform, the `workspace_id` argument names an Amazon Bedrock project, so put the project there instead of the workspace that your module names today.